A session budget in Claude Managed Agents is a spending cap set when the session is created, and it works by pausing. Ahead of every model request, the platform compares the consumed list cost with the cap. If the cap has been reached, the thread is paused. The session then becomes idle and reports `stop_reason: budget_reached`. It is not terminated, so the paused work can continue once the budget is raised above the consumed list cost or removed.